**IntelliSense shows `PushMessages` on the Claude C# tool runner. Can I rely on it to block a `delete_file` call?**

Don't rely on it. `runner.PushMessages(...)` shares its name with the `pushMessages` take-over in TypeScript and PHP, where pushing the assistant turn plus a `tool_result` for every call stops the tools. In C# it has no such effect: the function still runs, so the file would be deleted.

On the C# tool runner (beta), the check belongs inside the tool's `Run` method. Decide there whether the deletion may proceed, and if it may not, return a "user declined" result instead of executing. Gating inside the function works in every SDK. You can also write a manual loop, which is recommended for human-in-the-loop approval.